One way to lay out a role prompt for Claude is to put the persona's role in the system prompt and everything else in the user turn, in this order: the end user's question inside XML tags, the rules for interaction, and the scenario guidelines. The question is marked off like this, with the placeholder standing for the user's text:

```text
<user_query>
{{USER_QUERY}}
</user_query>
```

That arrangement comes from AcmeBot, the enterprise chatbot that Anthropic offers as an example of keeping Claude in character.